`approval_basis` tells how a request was allowed on a `remote_tool_call` Control block, the event in Anthropic's Compliance API remote session messages where the server sends the user's computer a request about a tool call. `attested` means the server matched the call to an approval from the user's Claude app. `carried` means it was sent as allowed on another basis, which does not show whether a person approved. `ask` means it was not sent as allowed, including requests to decline a call or say what became of it. A null means the server sent the request as the session wrote it, and `decision` and `caller_permission_mode` are then null too.